Archiving sessions is how earlier `runc` sessions are ended after a self-hosted Claude Managed Agents install on Kubernetes moves to gVisor or Kata. The move does not change those sessions, which keep running under `runc`, the standard container runtime. Archiving deletes each session's `/workspace` volume, so copy out any files you need before you archive.